`anthropic.BetaOrganizationUserListParams` is the Go SDK parameter type for listing organization members with the Claude Admin API, the API that manages an Anthropic organization. Its name shows the pattern that Go parameter types for the Admin API follow. The `Limit` field is set through the helper `anthropic.Int`, as in `anthropic.Int(10)`.

```go
anthropic.BetaOrganizationUserListParams{Limit: anthropic.Int(10)}
```